To learn which plugins have appeared in a Claude Enterprise organization since your previous check, keep the `id` values from that earlier listing. Then request the full list again from the Plugins API with `GET /v1/organizations/plugins` and look for IDs you have not seen. Timestamps are the wrong tool here: a new arrival's creation time can predate your last listing, so the `created_at[gt]` filter might leave it out.